**Decision guide: where does this check belong in the Claude Agent SDK?**

In the OpenAI Agents SDK the placement of a guardrail is settled by a decorator. `@input_guardrail` looks at the user's message while the agent runs concurrently, `@output_guardrail` looks at the final answer, and both are attached to the `Agent`. A block is signaled with `GuardrailFunctionOutput(tripwire_triggered=True)`, which raises `InputGuardrailTripwireTriggered` or the matching output exception. When porting to the Claude Agent SDK in Python, start by asking what the check inspects.

**It inspects the user's message.** Two options exist: a plain function called before the agent starts, or a `UserPromptSubmit` hook, a callback that can block a prompt before Claude receives it. The plain function has two advantages. You control the rejection message that the user sees, and the logic stays visible in your run function instead of being registered on the `ClaudeAgentOptions` object. An expense agent that must reply "please include a dollar amount" fits the plain function.

**It inspects the agent's final answer.** Write a plain function and call it on `ResultMessage.result`, where `ResultMessage` is the last event of a run. The `Stop` hook may look like a candidate, but it fires after the response completes and does not rewrite output, so `@output_guardrail` has no clean hook equivalent.

**It inspects an action that the agent is about to take.** This is a tool-level guardrail, a different use case from validating messages. A `PreToolUse` hook gates tool calls and is the pattern to use.